How an administrator writes model settings such as `inferenceModels`, `defaultModelEffort`, and `alwaysStartWithDefaultModel` depends on how the configuration reaches the device. Claude Desktop on third-party (3P) expects plain JSON in two places: the response from a bootstrap server and the managed file on Linux. Delivering the settings through a macOS profile or the Windows registry keeps the values the same but requires encoding them, following the rules that the product's documentation gives under Value types.